**Q: I added our batch job's service account to just one workspace, "analytics". That means it can't see Files API uploads anywhere else, correct?**

Not quite. Every service account can use the Default Workspace in addition to any workspace you add it to, and so can every user whose organization role allows API access. Your batch job's account therefore has "analytics" plus the Default Workspace. Files API uploads are accessible across the whole workspace that holds them, so anything uploaded to the Default Workspace is within that account's reach.

For files that must stay separate, skip the Default Workspace. Put them in a workspace of their own, and access them only with API keys scoped to that workspace.